**`precompute_reuse` = `miss_not_ready` on a Claude Code compaction event. Meaning?**

It means Claude Code computed a fresh summary for that compaction and didn't reuse one prepared in advance. Auto-compaction can build a summary in the background before the context window fills, and this attribute of the `claude_code.compaction` OpenTelemetry event reports what became of it.

A value of `"hit"` says the prepared summary was reused. The other three values, `"miss_custom_instructions"`, `"miss_hook"`, and `"miss_not_ready"`, each name the reason a new summary was computed. You'll see the attribute only when `trigger` is `"manual"`, or when it is `"auto"` for an idle compaction in an interactive terminal session.